Two colleagues at a subtitle-editing software company compare notes. One reaches Claude through AWS, the other through Google Cloud, and both want their workspace's safety data in a bucket of their own. They hope to share one checklist.

The feature is customer-owned storage in the Enterprise Frontier Safeguards (EFS) beta, which keeps a workspace's Sealed Safety Data in a bucket in your own cloud account, and their starting points differ. The colleague on Claude Platform on AWS begins with the procedure "Set up Enterprise Frontier Safeguards on Claude Platform on AWS" and uses the customer-owned storage steps for the bucket itself. The colleague on Claude Models on Google Cloud (Anthropic managed) begins with that platform's own procedure, "Set up Enterprise Frontier Safeguards on Claude Models on Google Cloud (Anthropic managed)." Each checklist should open with the matching procedure.